**Decision guide: enter a spend cap or continue without one?**

During approval for Linked billing (in beta, part of Claude Platform OAuth), the customer reaches a screen titled **Set a monthly spend limit**. It sets the app's spend cap, which limits how many US dollars the app can bill the customer's Claude organization each month. Nothing is prefilled in the amount field, and there are two ways forward.

**Enter an amount** when the customer wants a specific new figure. The screen takes whole US dollars, such as 200. The last screen repeats the cap for review before **Link and authorize**.

**Click Continue without a limit**, and confirm, when the customer doesn't want to save a new figure. The label can mislead, because this choice simply stores no new cap. Which limit governs depends on what already exists:

| Situation | Cap in force |
| --- | --- |
| The customer saved a cap for this app earlier | That earlier cap |
| No cap was saved for this app | The customer's default cap |
| The app isn't live yet | Separate rules for caps while testing |

The decision isn't permanent. The customer can revise the cap afterward on the Linked platforms page, `platform.claude.com/keys/linked-platforms`, which is also where the app gets unlinked. That page belongs to Anthropic, so the change is made outside the developer's product.

A cap also drives a warning. When spend hits 80 percent of it, Anthropic emails the organization's Admin and Billing members. The same members hear from Anthropic when the link is first made and when the customer unlinks the app.